Code that lives on a dev box or cloud VM can be worked on from the Claude desktop app, with Claude Code executing on the remote machine itself. The feature for this is SSH sessions, and it needs a machine that accepts your `ssh` login. It also suits tasks that can keep running after you close your laptop. Running the CLI directly on the remote machine is the alternative.